**Q: We called our Claude API service account `ci-deploy-bot`, and now it does more than deploys. Can I rename it with an update call?**

You can't. A service account's `name` is fixed as far as the Claude API's Update Service Account endpoint (`POST /v1/organizations/service_accounts/{service_account_id}`) is concerned. Exactly two fields are mutable there: `description` and `organization_role`. What you can do is rewrite the description so that it reflects the account's wider job:

```json
{
  "description": "Runs deploys and nightly builds"
}
```

The call needs an OAuth access token with the `org:admin` scope rather than an Admin API key, and it returns 400 if the service account has been archived.